`LevelFormat.DECIMAL` is the format that defines a numbered list level in the numbering config of the `docx` JavaScript library, and it is paired with `text: "%1."`. The example in `docx-js.md`, the docx skill tutorial from the resume-generator demo in anthropics/claude-agent-sdk-demos, also gives the level left alignment and an indent of `left: 720, hanging: 360`:

```javascript
{ reference: "first-numbered-list",
  levels: [{ level: 0, format: LevelFormat.DECIMAL, text: "%1.", alignment: AlignmentType.LEFT,
    style: { paragraph: { indent: { left: 720, hanging: 360 } } } }] }
```